Claude can stop watching a published page, following another Slack channel, or tracking a pull request it was subscribed to without telling anyone. One cause is that the Claude Tag session doing that work was inactive past the organization's chosen period and was deleted. On the Enterprise plan, that deletion comes from the **Retention period for Claude Tag sessions** setting in **Organization settings > Data and privacy**.